Claude may read an email through the Microsoft 365 connector and still be unable to open a file attached to it. That happens when the attachment is a Word, Excel, PowerPoint, or PDF file with its own blocked Microsoft Purview label. It also happens with any encrypted Office attachment or password-protected PDF, regardless of label. The cause is sensitivity label blocking, a beta feature for organizations on Enterprise plans.